**Am I right that in claude-code-base-action I can load an MCP server and list one of its tools in the allowed tools within the same step?**

Yes. The Claude Code Base Action lets you put `--mcp-config` and `--allowedTools` together in the `claude_args` input. Its README demonstrates the combination and names the MCP server's tool in the form `mcp__server-name__custom_tool`, with double underscores separating `mcp`, the server name and the tool name:

```yaml
- name: Run Claude Code with MCP and custom tools
  uses: anthropics/claude-code-base-action@beta
  with:
    prompt: "Access the custom MCP server and use its tools"
    claude_args: |
      --mcp-config "mcp-config.json"
      --allowedTools "Bash(git:*),Read,mcp__server-name__custom_tool"
    anthropic_api_key: ${{ secrets.ANTHROPIC_API_KEY }}
```

The MCP tool appears in the same comma-separated list as `Bash(git:*)` and `Read`.